After logging in to Claude Code on a new laptop, Femi finds connectors from claude.ai available in his terminal session, although he never configured them on this machine. For today's refactoring work he wants them out of the way.

Claude Code fetches claude.ai MCP servers by default for logged-in users. Setting the environment variable `ENABLE_CLAUDEAI_MCP_SERVERS` to `false` stops the fetch:

```bash
export ENABLE_CLAUDEAI_MCP_SERVERS=false
claude
```

A variable set in the shell lasts for that terminal session, which matches his one-day need. If Femi later decides to turn these servers off from a settings file, the right tool is the `disableClaudeAiConnectors` setting instead of this environment variable.